`KEEP_YEARS = 6` sits at the top of a seed supplier's analytics script, which uses it to predict which old staff conversations with Claude can still be fetched. The developer wonders whether one constant is right for everything.

It isn't. For local sessions in the Compliance API (those on users' machines, in Claude Enterprise organizations), 6 years is only the default. A custom conversation retention period replaces it when the organization has set a finite one, and organizations with HIPAA readiness enabled get 30 days. Anthropic holds this data.

Remote sessions, which run in the cloud, are held by Anthropic too, but no default period applies to them. Data from OpenTelemetry logging for Cowork and Claude Code is different again: it lives on the supplier's own infrastructure, under whatever policies the supplier sets. The script needs a separate rule for each of the three.